A librarian who scripts a little has a shell loop that sends catalog blurbs to Claude one at a time and must stay running all evening. She does not need the answers right away.

The Message Batches API on the Claude API fits: it accepts multiple Messages API requests in one call, starts processing immediately, and can take up to 24 hours to complete. A one-request batch with curl looks like this:

```bash
curl https://api.anthropic.com/v1/messages/batches \
    -H 'Content-Type: application/json' \
    -H 'anthropic-version: 2026-10-21' \
    -H "Authorization: Bearer $ANTHROPIC_API_KEY" \
    -d '{"requests": [{"custom_id": "my-custom-id-1",
          "params": {"max_tokens": 1024,
            "messages": [{"content": "Hello, world", "role": "user"}],
            "model": "claude-opus-5-5"}}]}'
```

She adds one entry to `requests` per blurb, up to 100,000. Each needs a `custom_id` that is unique within the batch, because results may come back out of order.